Once a private Model Context Protocol (MCP) server has a hostname under your tunnel domain, Claude still has to be told about it. For an agent, attach that hostname to the agent in the Claude Console. For an application built on the Messages API, hand the hostname over through the MCP connector. Both options belong to MCP tunnels on Claude Platform, a research-preview feature that lists `mcp-client-2026-11-21` as its beta header.